**Q: I thought the compliance feed only tracked changes to skills, like creating or deleting a version. So a download of a skill's content leaves no trace, right?**

Downloads through the Skills API do leave a record. The Claude Compliance API activity feed, `GET /v1/compliance/activities`, has a type called `platform_skill_version_content_downloaded`, which states that the content of a skill version was downloaded through the Skills API.

Two fields identify what was fetched: `skill_id` holds the tagged ID of the skill, and `version` is a string naming the version whose content was downloaded. The record also has an `actor` object and an optional `created_at` value. To list only these downloads, filter by type:

```
GET /v1/compliance/activities?activity_types[]=platform_skill_version_content_downloaded
```

The `activity_types[]` filter cannot be combined with `exclude_activity_types[]`.